The `bq` CLI gives Claude Code a route into BigQuery for data and analytics. Ask Claude to use `bq`, and it can pull and analyze metrics on the fly. The Claude Code team advises keeping a BigQuery skill checked into your codebase; skills live at `.claude/skills/<name>/SKILL.md`. BigQuery is only one case, since the approach works for any database that has a CLI, MCP, or API.